The executive-briefing skill in Anthropic's claude-agent-sdk-demos repository gives Claude four rules for presenting data in a briefing. Numbers are rounded for readability, so "$2.3M" is preferred to "$2,347,892". Figures are compared to benchmarks or previous periods. Deltas and trends are highlighted. Comparisons are chosen to resonate, with "10x faster" given as the better wording over "900% improvement".